`claude-lock.json` records the IDs of resources created by `ant apply`, and in the self-hosted sandbox demos of anthropics/claude-quickstarts it belongs in the demo directory. If it was created elsewhere, move it there. One condition applies: its keys must read `./agents/...`. When they carry a longer path, archive those resources from the directory where the lockfile was created:

```sh
ant apply --prune
```

Then apply again from the demo directory.